A DMCA counter-notice is addressed to the service provider's designated agent, specifically the one that received the original takedown. Above that recipient line sit the subscriber's address block and date; below it come the subject line "Re: Counter-Notification pursuant to 17 U.S.C. §512(g)", the four elements required by §512(g)(3) (each numbered or otherwise clearly separated), and a place to sign. That is the structure prescribed by counter mode, `/ip-legal:takedown --counter`, in the ip-legal plugin of Anthropic's claude-for-legal repository.